A newly appointed Owner at an architecture firm opens the company's Claude Enterprise numbers for the first time. The move to unified Claude, which merges chat and Claude Cowork, is coming, and he doesn't know which figures deserve his attention.

A good starting point is whatever could shift after the move. Five questions cover it:

- How much does the organization spend on Claude?
- How is that spend spread across members?
- How agentic is the work, meaning work where Claude runs code or works with files?
- What is the spend going toward?
- Is anyone reaching a spend limit?

He can examine the data in Analytics and on the Usage page, and add questions of his own. The answers let him decide where the firm's spend controls need to change and where they can stay as they are.